An architecture studio lets an agent comb through zoning documents for each new site. The office manager asks the developer for a plain promise: what is the worst one site review can cost, and is that figure exact?

The optional `budget` object (`Budget` in C# and Go) on a Claude Managed Agents session, in beta, gives most of that promise. It is passed at creation and acts as a hard ceiling on list cost, meaning everything the session consumes priced at public list rates. Once the running total reaches `max_list_cost`, for example `{"amount": "500", "currency": "USD"}` for $5, the session issues no new model requests. The figure is not exact to the cent, though. Enforcement happens between model requests, so the request that crosses the cap finishes first and the final list cost can land a fraction past it.